The Uber plugin for Claude lets a user jump directly into booking a trip in the Uber app. The booking itself is finished there: the plugin's listing in the Claude marketplace states that "all ride requests are handed off to the official Uber app to be completed securely." Claude is where the user sees the estimate, and the Uber app is where the request is completed.